"Sends data to another service" is a label that the Claude plugin marketplace attaches to one part of the Cortex AppSec (Palo Alto Networks) plugin, a security plugin for Claude Code. Anyone checking which piece of that plugin passes data outside can find it among the included items on the listing: the component marked this way is named Cortex Appsec.